**Q: Editing a LinkedIn draft in Content Studio: which skill?**

Use `write-linkedin-post`. This skill in TechWolf's Content Studio plugin writes or develops a LinkedIn post, and editing is within its scope. Its description on the Claude marketplace is emphatic: "Use ALWAYS for LinkedIn content - writing, drafting, developing ideas into drafts, or editing."

The same skill therefore handles a new post, a first draft, an idea that needs to become a draft, and changes to text you already have. The plugin's other LinkedIn-named skill, `brainstorm-linkedin`, generates post ideas from external material such as files and URLs, and its description says it is not for writing or developing drafts.